Which reference proteins a design is compared with depends on what kind of molecule it is. For small proteins, the published panel of marketed, clinical-stage and research small proteins can be used as it stands. For another modality or size, references of that kind are chosen from public sequences, for example INN records in ChEMBL, along with deposited structures containing the partner where available. This guidance appears on the back-tests page of Anthropic's Binder Gauntlet guide.